Scheduled deployments need no preparation when self-hosted Claude Managed Agents is rolled back from 0.20.0 to an older release. They can stay exactly as configured, unlike session advisors, which have to be removed from agents first. The cost is that they are inactive on the older release: scheduled deployments don't run until the installation is upgraded again.